# Code review: a Python job that syncs Claude project tags

This nightly job uses the Claude Admin API's project tag endpoints, which manage the key and value pairs on an organization's projects. The helpers `send`, `load_cache` and `build_body` are the author's own code. `send` adds authentication and the beta header `ce-project-tags-2026-10-09`, which the feature needs while in beta.

```python
BASE = "https://api.anthropic.com/v1/organizations/apps"

keys = load_cache("tag_keys")  # saved last week, includes allow_any_value
for project_id, name, value in rows:
    body = build_body(keys, name.lower(), value)
    send("POST", f"{BASE}/projects/{project_id.lower()}/tags", body)
```

**The base URL is right.** All project tag paths sit under it.

**Replace the cache with a fresh listing.** A run should begin by listing the tag keys, and a `404` error on that request means the run should stop:

```python
response = send("GET", f"{BASE}/project_tag_keys")
if response.status_code == 404:
    raise SystemExit("Listing tag keys returned 404")
```

**Don't persist `allow_any_value`.** An organization owner can switch it at any time, so last week's copy may be wrong tonight. Read it again in each run.

**Drop `project_id.lower()`.** A project ID is an opaque string. Send it unchanged.

**Drop `name.lower()` as well.** A name in `tags` must be identical to the tag key's `key`, case included. A key called `CostCenter` would no longer match after lowercasing. Values are compared just as strictly, and the same text in two Unicode forms counts as two values, so check how `rows` encodes accented text.

**Pace the loop.** These requests count toward the organization's Admin API rate limit. Each one names a single project, so a sheet covering 3,000 projects needs at least 3,000 update requests.